A general counsel is about to let her small in-house team clean out add-ons they no longer need. She asks what keeps a removal request from deleting the wrong thing.

The `uninstall` skill in the Legal Builder Hub, the claude-for-legal plugin from Anthropic for discovering and installing community legal skills, sets four safety rules for Claude:

1. Only uninstall community skills installed through the hub, and refuse if the skill is not recorded as installed.
2. Never uninstall a first-party plugin's skill, meaning a skill inside one of the 12 core plugins that ship with claude-for-legal.
3. Confirm before removing files, by showing every path to be deleted and proceeding only on an explicit `yes`.
4. Log the uninstall in `install-log.yaml` with action `uninstall` and a timestamp.